**Q: So our manager is forever late to her own meetings, and our Zoom bot gives up before she shows. I'm working from the Linux Meeting SDK bot guide in the Zoom plugin. Which knob do I turn, and when would I turn it the other way?**

Raise `join_retry_attempts`, the maximum number of tries the bot makes to join (default 5). The guide, part of the partner-built Zoom plugin in `anthropics/knowledge-work-plugins`, says to increase it for high-priority meetings or when the owner is often late, and to lower it for testing or short-lived meetings. The owner is the Zoom user on whose behalf the bot joins. The companion setting, `join_retry_interval_ms` (default 60000), should go up for meetings with a long pre-join buffer and down when you need faster failure detection.